# Design note: token lifetimes for Azure workloads federated with the Claude API

**Context.** With Workload Identity Federation, an Azure workload exchanges a Microsoft Entra token for an Anthropic access token. The federation issuer, Anthropic's record of the Entra tenant, has a `max_jwt_lifetime_seconds` setting, and tokens whose span from `iat` to `exp` exceeds it are rejected. Our tenant has two kinds of workload.

**Managed identities (VMs, VM Scale Sets, App Service, Functions, Container Apps).** Azure issues these tokens with as much as 24 hours between `iat` and `exp`. Neither the issuer's 1-hour default nor the `7500` written by the Microsoft Entra tile of the Claude Console's **Connect workload** wizard is long enough. This path needs `86400`.

**Pods on Azure Kubernetes Service (AKS) with Entra Workload Identity.** The pod swaps its projected Kubernetes token for an Entra token through a `client_credentials` grant. Such tokens default to a randomly chosen window of 60 to 90 minutes, which `7500` covers. A tenant token-lifetime policy or Continuous Access Evaluation can extend the window.

**Decision.** Since both paths run in the tenant, the issuer uses `86400`, which covers both:

```json
{
  "name": "azure-prod-tenant",
  "issuer_url": "https://login.microsoftonline.com/<TENANT_ID>/v2.0",
  "jwks": { "type": "discovery" },
  "max_jwt_lifetime_seconds": 86400
}
```

**Cost.** A leaked Entra token remains exchangeable for longer. If one leaks, disable the federation rule.

**Failure mode.** A limit that is too low produces the opaque `401` `authentication_error` with the message `Authentication failed`, which does not name the cause. Look up the deny reason at `platform.claude.com/keys/workload-identity?tab=history` in the Claude Console, then decode the token and check lifetime along with issuer, audience and claim names.

**Out of scope.** An AKS pod can also bypass Entra and present its projected token straight to Anthropic. That setup registers the cluster's OIDC issuer instead of the tenant.